Wasted filament tipped off the operator of a 3D-printing farm. Its agent asks the farm's server to start print jobs, and after a dropped connection the server ran jobs that had already been started.

When a client reconnects to a Claude Managed Agents session, `events.list()` returns the full event history, old calls included. Executing every call found there repeats work. Each call belongs to one of three groups:

- It already has a result. The client doesn't start it.
- The client's own record shows that it started the call. The client doesn't start it again, even though no result exists yet.
- It has neither a result nor an entry in that record. The client answers it.

The middle group depends on the farm's server noting each call when it begins. Sessions that use async tools have their own reconnecting guidance.